**Telling a cut-off assistant message from a finished one**

Calling `interrupt()` in the Claude Agent SDK for TypeScript can truncate an assistant message in the middle of its stream, and an application then holds a partial message instead of a completed one. Release 0.3.214 made the difference readable on the message itself. An assistant message that the interrupt truncated carries a flag for consumers to check, and that flag is `aborted: true`.